With an `agent` and an `environment` object already in her Python script, a developer at a furniture retailer wants a ready-made template for running the agent once a week, which she can then adapt to her own job.

The Python SDK call for a Claude Managed Agents scheduled deployment, which creates a session on each cron firing, is `client.beta.deployments.create`:

```python
deployment = client.beta.deployments.create(
    name="Weekly compliance scan",
    agent=agent.id,
    environment_id=environment.id,
    async_tools={"type": "enabled"},
    initial_events=[
        {
            "type": "user.message",
            "content": [{"type": "text", "text": "Run the weekly compliance scan."}],
        },
    ],
    schedule={
        "type": "cron",
        "expression": "0 20 * * 5",
        "timezone": "America/New_York",
    },
)
```

She swaps in her own `name`, message text and `schedule`; this sample fires Fridays at 8:00 PM New York time. `agent` and `environment_id` are required, `initial_events` needs at least one starting event, and `async_tools` should be set on new deployments. The SDK supplies the required `managed-agents-2026-04-01` beta header.